**Q: One of our Workflow runs in Claude Code did something strange yesterday. How can I pull up only the API calls and tool results from that run?**

Filter your OpenTelemetry events by `workflow.run_id`. Claude Code puts this run identifier, which is prefixed `wf_`, on the API and tool events emitted by agents that belong to a Workflow tool run. Selecting a single value reconstructs that run's API requests and tool results.

To find the value, look at the Workflow tool result: the run identifier reported there matches `workflow.run_id`. Query your events rather than your metrics, since this attribute is never attached to metrics, where it would cause unbounded cardinality.